Some advertising requests cross several areas at once, touching reporting, creative and optimization together. For those tasks, and for paid-social strategy or campaign planning, the Adspirer Social Ads plugin for Claude supplies a skill that does the planning and coordination of Meta and TikTok advertising through Adspirer. The skill is named `adspirer-paid-social`.